An insurance claims system built on the Claude API has three wishes. Adjusters keep asking new questions about the same policy PDF, a large pile of claim forms needs processing, and claim numbers have to be pulled out and passed to an internal lookup function.

PDF support combines with a different Claude Platform feature for each. Prompt caching improves performance for repeated analysis, so the policy's `document` block gets `"cache_control": {"type": "ephemeral"}`. Batch processing handles documents at high volume: the Message Batches API processes many PDFs in one request, created in Python with `client.messages.batches.create`, where each entry has a `custom_id` and `params`. Tool use covers the third wish, letting Claude extract specific information from a document, such as a claim number, for use as a tool input. In all three cases the PDF is still supplied through a `document` content block.